`error` is an object field in the example deployment run returned by the Claude API's beta Run Deployment Now endpoint. It has two members, a `message` and a `type`. The example uses `"environment_archived_error"` as the type:

```json
"error": {
  "message": "message",
  "type": "environment_archived_error"
}
```

The field appears inside the example 200 response body of `POST /v1/deployments/{deployment_id}/run`.